Claude Code mods, TypeScript functions that change how Claude Code works, can also change what the user sees. A mod can edit or replace part of the interface that Claude Code draws, such as a tool result or a question from Claude. It can add buttons and inputs, and other mods can respond when the user presses them. At launch on October 1, 2026, a mod could target the terminal, the desktop app, or both.